**`strict: true`: three symptoms, one condition**

`strict: true` on a Claude API tool definition enables strict mode, which addresses three related problems in tool calls. Parameters of the wrong type likely stem from an ambiguous schema. Parameters that the schema doesn't contain likely come from model over-generation without strict mode. Values outside an enum have missing strict mode as one likely cause, and an enum that is too large as the other. The setting can be added only when the tool's schema falls within the subset that strict mode supports.